A freelance integrator has copied a mailbox path into his HTTP client and realizes he has no host to put in front of it. He also wants Zoom's own machine-readable definition to check his work against.

Both addresses appear in `references/mail.md`, the Zoom Mail API reference in the `rest-api` skill of the partner-built Zoom plugin for Claude (GitHub repository `anthropics/knowledge-work-plugins`). According to that file, the base URL is:

```
https://api.zoom.us/v2
```

The canonical OpenAPI JSON, which the reference mirrors, is at:

```
https://developers.zoom.us/api-hub/mail/methods/endpoints.json
```

The endpoint paths in the tables are written without the base URL, so he joins the two. The mailbox profile call becomes `GET https://api.zoom.us/v2/emails/mailboxes/{email}/profile`. For authentication details, the file points to `authentication.md`.